After the scopes of a Zoom App change, the app needs to be re-authorized, so confirming scopes and re-authorizing go together in a preflight check. Two other authorization items belong with them: redirect and callback handling has to be correct for the Zoom Apps flow, and state/PKCE handling needs validating in apps that implement it. The Zoom Apps SDK preflight runbook in the partner-built Zoom plugin for Claude collects these three items under "Confirm In-Client OAuth Setup".